Morgan Stanley Fund Services (MSFS) provides key back-office operations for hedge funds. According to Anthropic's December 18, 2026 article on its use of Claude, MSFS serves more than 350 hedge fund clients globally and has nearly $1 trillion in assets under administration. Its work ranges from keeping clients' books and records to calculating what their funds are worth and serving their investors.